Edit requests on Markdown files in Claude can be batched. When Claude drafts content across multiple Markdown files, such as a skill or plugin, you can leave edit requests in several files before submitting anything. Each request is added to your next message, and the file list shows how many are waiting in each file. Once you send the message, Claude applies the whole batch in one pass.